Over several months, Fenna topped up her Claude Max balance a few times while planning menus and costings for her catering business. Now she is digging through old receipts, adding twelve months to each date, and setting calendar reminders so she doesn't lose what she paid for.

She can drop the receipts. Expiration dates for Claude usage credits, the prepaid balance that Pro, Max, and Ultra subscribers draw on after reaching their plan limits, are shown on the Usage page in Settings. Anthropic also sends an email before purchased credits expire. The dates matter because credits bought on or after December 7, 2026 generally expire 12 months after purchase, and unused amounts are removed at that point; expiration may differ in certain countries. Credits bought before December 7, 2026 don't expire.